Collapsing ambiguity into one governed answer, making the answer easy to discover, and flagging when either has gone stale are three measures, each aimed at a failure mode of analytics agents. Together they account for the largest gains one team has seen in Claude-driven self-service analytics. That team is Anthropic's own data team, which drew this conclusion in "How Anthropic enables self-service data analytics with Claude," published June 3, 2026.